`auth.refresh` turns on auto-refresh for an `mcp_oauth` credential, the Claude Managed Agents (beta) vault entry that holds OAuth tokens for an MCP server. It has four fields, and Anthropic posts the `refresh_token` grant to the URL in `token_endpoint`. You obtain the initial access and refresh tokens yourself, following the MCP server's documentation.

```json
"refresh": {
  "refresh_token": "<refresh token>",
  "client_id": "<your OAuth client_id>",
  "token_endpoint": "https://api.notion.com/v1/oauth/token",
  "token_endpoint_auth": { "type": "none" }
}
```